**Q: In my Claude API eval the wordier prompt variant keeps winning with the LLM judge, though when I read the answers they don't seem any better. Am I imagining it?**

Probably not. What you describe matches verbosity bias, a known weakness of LLM judges (models used to score other models' outputs). Unless told otherwise, judges reliably prefer longer answers, so a variant can gain ground simply by writing more.

The countermeasure goes in the judge prompt: tell the judge not to reward length for its own sake. Check whether yours says that. If it doesn't, add the instruction and rerun the comparison, since your current ranking may reflect answer length more than the quality you wanted to measure.